**Automating tool loops and wrapping requests in the Anthropic SDKs**

Custom tools on the Claude API require a loop: Claude asks to call a tool, application code executes it, and the result is returned to Claude. Developers who do not want to write that cycle themselves can hand it to the SDK helper known as the tool runner. A separate need is executing one's own code ahead of every outgoing request and again once the response has come back. The Anthropic SDKs offer a hook for this called SDK middleware.